**How a mod learns of a restart or its own removal**

When a user turns off or uninstalls a Claude Code plugin, the mod (extension code) belonging to it is told through the `session.end` event with the reason `unload`. The same event also fires when Claude Code restarts itself, for instance on `/tui`. These triggers, and the `unload` reason itself, were new in version 2.1.333 of November 30, 2026.